A developer at a small tutoring company has been asked to add live video lessons to the phone app her team already maintains in Flutter, and she wants to know where to begin with Zoom. The partner-built Zoom plugin for Claude, kept in the anthropics/knowledge-work-plugins repository on GitHub, has a use case written for this kind of job. It is called Flutter Video Sessions, and it is the flow to follow when building custom real-time video sessions in a Flutter mobile app. The plugin itself helps plan, build and debug Zoom integrations. The use case's file is `partner-built/zoom-plugin/skills/general/use-cases/flutter-video-sessions.md`, and it sets out when the flow applies, which skills to chain, and the typical steps of a session.